**I haven't finished setting up ai-governance-legal and my `## Outputs` section still says `[PLACEHOLDER]`. I think I can still ask policy-monitor about one proposed practice, just not sweep. Is that so?**

That is so. When `## Outputs` in the plugin's CLAUDE.md config contains `[PLACEHOLDER]`, the policy-monitor skill in Anthropic's claude-for-legal repository has Claude say that outputs aren't configured yet and offer a direct-query check. You describe what you plan to do, and it diffs that against your current AI policy. The crawl sweep, which scans saved outputs for drift from the policy, is not available until you run the setup interview and provide the outputs folder path:

```
/ai-governance-legal:cold-start-interview
```